**How much does the matter-workspace skill in the employment-legal plugin decide by itself? I'm thinking of where drafts get saved and when it's okay to look at other matters.**

It decides neither. In Anthropic's claude-for-legal repository, the employment-legal plugin's matter-workspace skill is a thin file-management layer. It does not auto-route outputs: it tells the substantive skill, the one doing the legal work, which matter folder is active, and that substantive skill decides where to write. What goes into the folder is likewise outside the matter-workspace skill's say. On reading across matters, it makes no judgment about whether that is appropriate. It reads the `Cross-matter context` flag in the practice-level CLAUDE.md and obeys it.